**Q: I'm reading some code written for Claude 3-era models, and it starts Claude's reply with a lone curly brace. What was that trick for?**

That is prefilling, which means supplying the beginning of Claude's response yourself. According to the evaluation output in the Claude Cookbook's "Retrieval augmented generation" guide (July 2, 2024, written for Claude 3-era models), the prefill text is a single character:

```
{
```

Prefilling with `{` makes Claude skip the preamble or explanation and output JSON directly. The result is more concise and easier for programs to parse. Treat this as a description of Claude 3-era behavior from July 2024, when the guide's recorded run used Claude 3 Haiku for generation and Claude 3.5 Sonnet as the judge.